# Worked Example: Reading and Answering a Review Case in the Claude API

The beta Claude API has endpoints under `/v1/compliance/review` for review cases, review notices and review items. This example follows a reviewer through them in one possible order.

**Finding cases.** The reviewer calls List Review Cases, which covers every organization that the API key can reach. Results come newest first by default, and open and closed cases both appear unless `status` is set. A second call reads one case.

```http
GET /v1/compliance/review/cases
GET /v1/compliance/review/cases/{case_id}
```

**Checking notices.** Review notices are Anthropic's notices to the organizations within the key's reach, also listed newest first by default. The list includes a notice only when the API key can read every case in that notice's `case_ids`.

```http
GET /v1/compliance/review/notices
GET /v1/compliance/review/notices/{notice_id}
```

**Reading a flagged message.** A review item is a message that Anthropic flagged for the organization to review. Get Review Item returns it, including its request and response. In this example the message was recorded with a user profile, so the reviewer sends that profile's ID in the `anthropic-user-profile-id` header.

```http
GET /v1/compliance/review/items/{item_id}
```

**Sending a conclusion.** The reviewer finishes with Respond to Review Case. The response closes the case, and a closed case can't be reopened.

```http
POST /v1/compliance/review/cases/{case_id}/respond
```